**Which credential can update the Claude Code managed settings configuration**

A script that changes the Claude Code managed settings mode, or reorders the RBAC Groups that have settings, authenticates with an Admin API key at the organization level. It sends the request to Update Claude Code Managed Settings Configuration (`POST /v1/organizations/claude_code/managed_settings/configuration`), a beta Claude API endpoint that only Claude Enterprise organizations can reach. The key must also have been given one specific scope, which is `write:claude_code_managed_settings`.